**Delete** in a moved thread's menu, like deleting the whole Claude Code project, usually deletes the archived original too. That original is the claude.ai chat or cloud session that **Move to project** archived when it started the thread from a copy. If the original is still in your archive afterward, delete it there. Deleting only the archived original leaves the thread and its files in the project. Projects are in public beta.